**The text Claude wants to replace shows up three times**

*I assumed find-and-replace means replace everywhere, so my handler for Claude's text editor tool swaps every occurrence of `old_str`. Is that right?*

No. In the text editor tool (`str_replace_based_edit_tool`), the `str_replace` command swaps `old_str` for `new_str`, and the replacement should match exactly one location to avoid unintended edits. When your application finds several matches, it should send back an error `tool_result` instead of editing:

```json
{
  "role": "user",
  "content": [
    {
      "type": "tool_result",
      "tool_use_id": "toolu_01A09q90qw90lq917835lq9",
      "content": "Error: Found 3 matches for replacement text. Please provide more context to make a unique match.",
      "is_error": true
    }
  ]
}
```

That message gives Claude the number of matches and asks for more context so that the target becomes unique. Keep `"is_error": true` on the block.